A freelance developer is reusing a client's cloud environment for a job that needs certain Python and Node.js libraries. Before starting, he wants to see which libraries the environment is set to install.

The `anthropic_beta_environment` data source in the Anthropic Terraform provider (public beta) shows this under `config.cloud.packages`. Six read-only List of String attributes name the packages to install: `apt` for Ubuntu/Debian, `cargo` for Rust, `gem` for Ruby, `go` for Go, `npm` for Node.js and `pip` for Python. A `type` String gives the package configuration type, and its only available value is "packages". For his job, `pip` and `npm` are the lists to read.

```hcl
variable "environment_id" {
  type = string
}

data "anthropic_beta_environment" "job" {
  environment_id = var.environment_id
}

output "python_packages" {
  value = data.anthropic_beta_environment.job.config.cloud.packages.pip
}

output "node_packages" {
  value = data.anthropic_beta_environment.job.config.cloud.packages.npm
}
```